The search feature is built, but a product engineer at a retailer still needs sign-off from a design lead who has never seen the area and a senior architect who knows every pitfall. Anthropic's Thariq Shihipar calls getting buy-in and approvals one of the most important parts of shipping something. In "A field guide to Claude Fable 5: Finding your unknowns" (July 6, 2026), he recommends building pitch and explainer artifacts after implementation. He gives two reasons, which match the engineer's two reviewers. When reviewers start with the same unknowns the author did, meaning the same gaps in knowledge, the artifacts accelerate understanding. When experts want to see that the author accounted for the unknowns and common failure points they would have anticipated, the artifacts accelerate approvals.